Which file gets edited? A credit-union developer is preparing split metadata, the method in which OAuth discovery documents list one hostname for browsers and an MCP tunnel hostname for Claude, so that staff can reach a branch-procedures MCP server from Claude Enterprise. The identity provider could publish its details at more than one location.

On the authorization server's side, the choice follows three cases:

- The normal target is `/.well-known/oauth-authorization-server`.
- A server that publishes only `/.well-known/openid-configuration` gets its edits there instead.
- When the new `issuer` has a path, such as `/realms/example`, the document is `/.well-known/oauth-authorization-server/realms/example`.

The credit union's new issuer ends in `/realms/example`, so the third case applies. The authorization server needs its tunnel route before these edits, and afterwards clients on the internal network that read the documents can't sign in.